**The local session endpoints of Claude's Compliance API rejected my Admin API key. Is it worth retrying against the remote ones?**

A retry will fail the same way. Admin API keys, the ones shaped like `sk-ant-admin01-...`, are accepted by neither endpoint family. A call authenticated with one returns 403 Forbidden on both paths:

```
/v1/compliance/apps/sessions/local
/v1/compliance/apps/sessions/remote
```

The credential to use is a Compliance Access Key that has the `read:compliance_user_data` scope. That one key and scope works for local sessions (those on users' machines) and for remote sessions (those in the cloud). Keep in mind that the session endpoints are open only to Claude Enterprise organizations, so the key needs to belong to one.